Protecting the SDK Secret is the reason a Zoom Meeting SDK signature must be produced on a server. That signature is a JSON Web Token (JWT), and it is what the Meeting SDK uses to authenticate a user joining a meeting. This rule appears in the Meeting SDK authorization reference, part of the partner-built Zoom plugin found at partner-built/zoom-plugin in Anthropic's knowledge-work-plugins repository on GitHub.